A craft brewery wants an agent to turn a quarter's batch logs into a yield workbook. Today the developer opens each result, lists what is missing, and asks again until it looks complete.

Claude Managed Agents (beta) can take over that cycle through an outcome, a stated definition of "done" that a separate grader checks after each iteration. It is set by sending the session an event of type `"user.define_outcome"`. In the Python SDK, the event looks like this:

```python
{
    "type": "user.define_outcome",
    "description": "Build a quarterly batch yield workbook in .xlsx",
    "rubric": {"type": "text", "content": RUBRIC_MD},
    "max_iterations": 4,
}
```

The `description` string is the task. The `rubric`, Markdown criteria for the grader, is required. `max_iterations` is an optional integer: leaving it out gives 3, and the highest accepted value is 20.